# Questions about Claude for M365 tokens under the Enterprise Admin Console

An organization can manage the Claude for M365 add-in from the Enterprise Admin Console. Doing so changes where several tokens are kept on members' devices.

**Where do Claude for Outlook's Microsoft Graph tokens go?**
While a member is signed in to Claude for Outlook with such an organization, Microsoft's sign-in library keeps new tokens for its Graph calls in memory only.

**Does local storage then hold no Microsoft tokens?**
It can still hold some. The library continues to save tokens from an Amazon Bedrock sign-in to local storage, and those include a Microsoft Graph access token with the `User.Read` permission. Tokens it saved there earlier are not removed either.

**What does a Microsoft sign-in managed from the console store?**
It stores a short-lived token from Microsoft Entra ID for your gateway or Foundry resource. Microsoft's library keeps that sign-in's tokens only in memory.

**How does that compare with Bedrock and Foundry sign-ins?**
Amazon Bedrock stores short-lived AWS credentials along with the user's Entra ID token and sign-in name. Foundry through Microsoft Entra ID stores a short-lived Entra ID access token for whichever resource the Entra scope in your manifest names. The add-in renews these, and the managed Microsoft sign-in's token, without user action.

**Why are members asked to log in again when they switch Office apps?**
Ordinarily the add-in writes the sign-in twice: once in browser storage, and once in the storage Office provides for the add-in where that exists. It falls back on the Office copy when the browser copy is missing. A Claude account sign-in to a console-managed organization is excluded from this and lives only in local storage, so another Office app can prompt for a fresh login.